A contract developer named Tomasz is about to take on a workflow project that has several distinct stages. The design has to be planned, the code written, failures chased down, prompts drafted, and the result checked. He wonders whether Claude Code can offer a dedicated helper for each of those jobs.

The Output.ai plugin, a workflow development toolkit for Claude Code, is organized along those lines. Its Claude marketplace listing says that it adds 5 specialist agents, which are agents that each have a single role. The five are a planner, a builder, a debugger, a prompt writer and a quality reviewer. Tomasz's list of stages matches that set one for one: planning has the planner, construction has the builder, failures have the debugger, prompts have the prompt writer, and the final check has the quality reviewer.